A creative brief that arrives with a budget cap is the next step that Magnific described for its MCP server, which exposes its tools to Claude. In the planned flow, Claude would work out the price of each step, produce the assets and pay along the way. At the time of Anthropic's case study this was work in progress with Stripe. The mechanism is an open standard that Stripe co-authored so agents can pay for services on their own, called the Machine Payments Protocol.